**Q: My plugin skill's SKILL.md has ballooned to around 4,000 words because I kept adding detail. Is that a problem, and if so, where should the extra material go?**

It exceeds the guideline. The writing style rules in the component schemas of the create-cowork-plugin skill (part of the cowork-plugin-management plugin in anthropics/knowledge-work-plugins) say to keep the SKILL.md body under 3,000 words, with 1,500-2,000 words as the ideal range. Detailed content belongs in the skill's `references/` directory, which holds docs that are loaded on demand. In practice, the core knowledge stays in SKILL.md, and the longer material moves into files such as `references/patterns.md` or `references/advanced.md`, the two reference files in the sample skill layout.